**`Date.now()` in a system prompt, and its relatives**

`Date.now()` placed in a system prompt is a silent invalidator of the Claude API prompt cache. Caching is a prefix match, so any byte that changes invalidates everything after it. A UUID in the system prompt does the same damage, as do non-deterministic key ordering and a tool set that varies between requests. This TypeScript request field changes with the clock and breaks caching:

```typescript
system: `Time: ${Date.now()}. You are an expert on this large document...`,
```